**Three nested levels down to a Skill's file reference**

Reaching the identifier of a document that an Agent Skill generated means descending through the code-execution tool results in the Claude Messages API response. Start with the response's content blocks, pick the tool results, confirm the type of their content, then read the list inside. A Python comprehension does all of this:

```python
file_ids = [
    file.file_id
    for item in response.content
    if item.type == "bash_code_execution_tool_result"
    and item.content.type == "bash_code_execution_result"
    for file in item.content.content
]
```

Each innermost element carrying a `file_id` is a `bash_code_execution_output` block.